When Claude's reply in Slack draws only on your typed words and not on the attached screenshot or PDF, check the file size. An image above roughly 3.75 MB or a PDF above 5 MB is unreadable, so the answer comes from the remainder of the message. Three fixes get the content through: shrink the image, break the PDF into parts, or paste its text. The behavior belongs to Claude Tag, Claude in a Slack workspace.